**Q: My Claude Code session reads web pages through the built-in `web-fetch` subagent, and the main conversation has no `WebFetch` tool. I take it my custom research subagent can't fetch pages either?**

It still can. In a session where Claude reads web pages through the built-in `web-fetch` subagent, three kinds of conversation have no `WebFetch` tool of their own: the main conversation, forks, and agent-team teammates. Other subagents that Claude starts with the Agent tool can still call `WebFetch` themselves, and a custom research subagent started that way is one of them. `WebFetch` is also among the built-in tools that a background subagent keeps, so running in the background, the default, doesn't remove it.